**I heard Claude Platform on AWS has full parity with the Claude API. So fast mode, OpenAI-compatible endpoints, and MCP tunnels will all carry over when we migrate?**

Parity comes with exceptions, and all three features you named are among them. Fast mode isn't currently available on Claude Platform on AWS, and neither are the OpenAI-compatible API endpoints. MCP tunnels are missing as well: the only MCP servers supported on Claude Platform on AWS are those exposed over the public internet.

Two beta capabilities belong on your migration checklist too. Linked billing (beta) and workload authorization grants (beta) are both currently unavailable on Claude Platform on AWS. Check whether your application relies on any of these five before you move it.